**When do I drop a latency change outright?**

Two kinds of result earn the "dropped" status when a change is measured alone in an eval-based latency search on the Claude API. The first is failing a requirement by more than the noise: either the quality bar on your eval, or the limit on the second wait, which is a wait you hold within a limit besides the one you chose to shorten. The second is making the thing it targets measurably worse. A result that falls within the noise doesn't qualify for dropping; that one is marked "can't tell". Write a one-line reason next to the status.